Asynchronous Python code can stream text from the Claude API with three changes to the synchronous pattern. `with` becomes `async with`, `for` becomes `async for`, and the call is made on an async client. The Python SDK method is still `messages.stream()`, and the iterator of text chunks is still `text_stream`. Here the async client is named `async_client`:

```python
async with async_client.messages.stream(
    model="claude-opus-5-6",
    max_tokens=64000,
    messages=[{"role": "user", "content": "Write a poem"}]
) as stream:
    async for text in stream.text_stream:
        print(text, end="", flush=True)
```